**Two reasons replies get cut short after upgrading Sonnet**

Truncated replies following a move from Claude Sonnet 4.6 to Claude Sonnet 5 can come from two changes. The same words now take more tokens, roughly 30 percent more under the new tokenizer, though content and workload shape shift the exact amount. In addition, Claude Sonnet 5 uses adaptive thinking unless told otherwise, and thinking spends part of the same allowance as the answer. Both effects land on one Claude API parameter, `max_tokens`, which caps thinking and response text together and should be rechecked.